**A notice that the wakeup won't fire**

Seeing a transcript notice in a Claude Code background session that a wakeup won't fire means a loop has stopped. The session's process was down, perhaps from a crash, at the moment the next iteration was due, and the notice appeared once the process restarted. Replying to the session with a request that Claude keep it running gets the loop going again. This limitation concerns the self-paced `/loop`, the kind whose interval Claude picks on each iteration.